Each time a request misbehaves, a developer on a birdwatching field-guide app pipes the network trace through a small `sed` script that she wrote to blank out her API key before attaching the file to a bug report.

For traces produced by the `ant` CLI, that step duplicates built-in behavior. The `--debug` flag prints the HTTP request and response to stderr with API keys already redacted. The CLI sends the key in the `Authorization` header, and the trace renders that line like this:

```text
Authorization: Bearer <REDACTED>
```

Running `ant --debug beta:agents list`, which lists agents (a beta resource), produces that line among the request headers. The placeholder stands where the key would be. The redaction covers API keys, while the trace otherwise reports the exact headers and bodies, so message text in a request is still visible.